**Q: Claude is installed org-wide on our Slack Enterprise Grid. Is a Claude Tag blocked channel pattern enough to keep it out of a single-workspace channel?**

Only if all three conditions hold:

- The pattern is on the **Slack** page.
- The Grid is paired with the `enterprise_` code.
- No other Claude organization is paired to a workspace in the Grid.

If one fails or can't be confirmed, add controls in each channel. Open the channel's page under **Claude's access > Channels** and turn off **Enable Claude Tag in this channel** at the top of the **General** tab. That switch isn't available if the **Slack** page shows **Respond in channels**. Also remove Claude in the channel:

```
/remove @Claude
```

A member can add Claude back afterward.